# Troubleshooting: Code sessions deleted too early or too late in Claude Desktop on 3P

These entries cover Claude Desktop in third-party (3P) mode, where `codeSessionRetentionDays` sets how many idle days a Code session lasts.

**Conversations disappeared before the period, or with no period set.** Check `cleanupPeriodDays`, a Claude Code setting. A value in Claude Code's managed settings, or a value under 2 in the user's own settings, can delete conversations sooner, whether or not `codeSessionRetentionDays` is set.

**An old session is still there.** Retention skips, among other things, sessions running or on screen, sessions under a different computer login or organization ID, prompt history, and shell snapshots. SSH and WSL sessions are also skipped unless `codeSessionRetentionIncludeSshAndWsl` is on.

**An SSH or WSL session outlived the period with that key on.** The key ("Delete idle SSH and WSL Code sessions", since 18.19841.0) needs `codeSessionRetentionDays` and adds 7 days, so a 60-day period means 67 idle days. Background commands, queued messages, or being unable to end Claude Code push deletion later, usually to the period plus 37 days (97 here). At that point the work is stopped or lost, though Claude Code may keep running.

**Claude Code ended on an SSH host.** Before deleting, the app ends Claude Code on a connected host if it looks idle, including work the app cannot see.

**A deleted remote conversation is wanted again.** Deletion is permanent, and expired sessions go at once. Files on the host or in WSL stay, transcripts included. Without a transcript on the host, the conversation is gone.

**One person should be exempt.** Set all three periods, `chatSessionRetentionDays`, `taskSessionRetentionDays` and `codeSessionRetentionDays`, to 3650 in that person's configuration.